**Advanced file analysis and sending a design**

Advanced file analysis determines whether a design can be sent to another app from beside a chat in Claude Desktop on third-party (3P). If the chat next to the open design lacks advanced file analysis, the user can't send the design from that place to an app such as Canva, Gamma, or Miro. The design itself isn't blocked: opening it from **Artifacts** in the sidebar lets the user send it from there. Sending designs to other apps requires Claude Desktop 20.10192.0 or later.